At a video game studio, writers draft dialogue in Claude chat, producers use Cowork, and engine programmers work in Claude Code. Dev, who administers the studio's Claude Enterprise organization as an Owner, wants one view of how all three are secured and how that setup measures against what Anthropic advises.

The Claude Enterprise security center gives that view. Released in beta on November 5, 2026, it is a page in Organization settings that shows Claude's security settings for chat, Cowork, and Claude Code on one page. It also compares those settings with Anthropic's configuration best practices. Dev opens Organization settings, goes to the security center, and reads the settings for all three products there, along with the comparison. Anthropic describes the page as guidance, not a certification or a guarantee of compliance with any law or standard.